**Q: I juggle several Claude conversations in VS Code. Can I step through them with a command instead of picking from the history each time?**

Yes, with Next Session and Previous Session in the Claude Code VS Code extension. Next Session switches to the session below the current one in Session history, and Previous Session switches to the one above.

Both require Claude Code v2.1.339 or later with the **New Look** setting on. New Look changes the design of the chat panel and the sessions list. To enable it, search VS Code's settings for `claudeCode.newLook`, select the **User** tab, check the box, and run **Developer: Reload Window** from the Command Palette in each open window. Neither session command has a keyboard shortcut.